For member sign-in from Claude Desktop, the Entra app of the Claude for Government Microsoft 365 connector gets three redirect URIs:

```text
http://localhost
ms-appx-web://Microsoft.AAD.BrokerPlugin/APPLICATION_CLIENT_ID
msauth.com.anthropic.claudefordesktop://auth
```

Only the second one is edited, by swapping its placeholder for the app's **Application (client) ID**. An administrator adds all three on the **Authentication** page, skipping both **Web** and the iOS/macOS card and choosing the Windows, UWP, and Console card named **Mobile and desktop applications**.